**I'm building a change log for our agent's memory. How can I tell what kind of change each history entry was, and does a rename get its own type?**

Read the `operation` field. In Claude Managed Agents memory stores (public beta), each change to a memory produces a memory version (`memver_...`), and its `operation` holds one of three values:

| API call | `operation` |
| --- | --- |
| `memories.create` at a new path | `"created"` |
| `memories.update` changing `content`, `path`, or both | `"modified"` |
| `memories.delete` | `"deleted"` |

A rename has no type of its own. You rename a memory by changing its `path` with `memories.update`, so the resulting version is marked `"modified"`, the same as a content edit or an update that changes both.